**Q: How do I fully delete a widget I made with Claude on iOS, and what else goes with it?**

Deletion happens in Artifacts rather than on the Home Screen:

1. Open the widget in Artifacts.
2. Tap the three-dot menu "···."
3. Tap "Delete."

Read the alert that appears. If it names a scheduled task, that task and its past runs are deleted along with the widget, and chats from those runs can be deleted too. The counts, lists, and other data you entered in the widget are lost as well. A task in a project, or one you made yourself, isn't stopped by deleting the widget. Claude-made Home Screen widgets are in beta on the Pro, Max, and Ultra plans.